**Q: Any hands-on example in Anthropic's Opus 5.5 webinar?**

There is one. Anthropic's "Opus 5.5 for Work" webinar works through a real project with Claude Opus 5.5 in three stages. The project starts with data analysis, moves on to writing a doc with a teammate, and finishes by presenting it in slide format. The walkthrough is one of the items that Anthropic lists under what viewers will learn, along with the improvements of Opus 5.5 over Opus 5.0 and how to set ambitious goals with Claude. The webinar is available on demand.